A developer at a language-tutoring startup wraps each Claude API call in a stopwatch and gets one number per reply. It cannot tell her whether students wait on a blank screen or on a long answer being written out.

Streaming exposes those moments. The Claude Cookbook "Latency Optimization on the Claude API" (published November 2, 2026) starts a clock just before sending and then iterates over the stream's events. On each `content_block_delta` event it records the first `text` delta, which gives time to first token (TTFT), and the first non-empty `thinking` delta. It then calls `stream.get_final_message()` for the complete message and records the end, which is time to last token (TTLT). The notebook needs Python 3.11 or later and `anthropic` 2.2.0 or later.

```python
marks = {}
start = time.perf_counter()
with client.messages.stream(**request) as stream:
    for event in stream:
        if event.type == "content_block_delta":
            kind = event.delta.type.removesuffix("_delta")
            if kind == "text" or (kind == "thinking" and event.delta.thinking):
                marks.setdefault(kind, time.perf_counter() - start)
    message = stream.get_final_message()
marks["done"] = time.perf_counter() - start
```